**Q: I've written a one-command Claude Code plugin and want to see what a fuller one looks like. Does Anthropic publish a worked example with several kinds of components?**

Yes. The GitHub repository `anthropics/claude-plugins-official` contains the `plugin-dev` plugin, and its `plugin-structure` skill includes a file called "Standard Plugin Example" at `examples/standard-plugin.md`. It walks through a sample Claude Code plugin named `code-quality`, which it describes as "A well-structured plugin with commands, agents, and skills." The file lays out the plugin's directory tree and then prints the contents of individual files, including the `plugin.json` manifest, command files and agent files. The full path in the repository is:

```
plugins/plugin-dev/skills/plugin-structure/examples/standard-plugin.md
```